A developer at an architecture firm dropped a letter from the address when connecting Claude to the firm's project archive. Having fixed the text, he is drafting a request for a whole new set of tokens.

He can discard it. When an MCP tunnel install in Claude Enterprise had only a wrong domain, the correction skips the credentials stage and moves directly to deploying the correct value.

An install with a wrong tunnel ID can skip that stage too, provided that three conditions all hold. The install's connect token appears on the correct tunnel's page in claude.ai. Its certificate authority (CA) fingerprint appears there as well and isn't revoked. And the tunnel's setup component never passed with a setup token belonging to another tunnel. If the ID was wrong and any one of these fails, the install goes through the steps for getting credentials for the correct tunnel.